A remediation plan for technical debt, built after the debt has been identified, categorized and prioritized, comes from the `tech-debt` skill. Test plans and coverage design at the unit, integration and end-to-end (e2e) levels come from `testing-strategy`. Onboarding guides, runbooks, API docs and READMEs are written and maintained by `documentation`. These three skills, which Claude applies automatically when relevant, belong to the engineering plugin in Anthropic's `anthropics/knowledge-work-plugins` repository.